"If we change the settings next quarter, the saved prompts go away, right?" asks a developer of an internal parts-lookup assistant at a boat builder. The company uses Claude Platform on AWS and is about to get access to a beta.

They don't go away. Once an organization has access to Enterprise Frontier Safeguards (EFS, in beta), workspaces configured to retain data may keep copies of API requests and responses, whether they use Anthropic-managed storage or the customer's own bucket. Reconfiguring workspace or organization settings later doesn't remove copies already kept.

Keeping a copy also doesn't make it readable. The boat builder's team can read a copy only if it connects **Safety Case and Transcript storage** or if Anthropic flags that copy for the team's review. Because the change comes with access itself, the developer should check every data-retaining workspace before the terms are accepted.